# A conversation about a provisioning tool with only an API key field

Two engineers are wiring a provisioning tool to the Claude Admin API for their Claude Console organization. The tool accepts an API key and nothing else.

**Priya:** It has two jobs. It sets External Storage on new workspaces by sending `inference_data_privacy` to `POST /v1/organizations/workspaces`, and it attaches each workspace to our OpenTelemetry destination with `POST /v1/organizations/telemetry_destinations/{destination_id}/workspaces/{workspace_id}`. Both count as sensitive actions, so an access token is the standard credential.

**Tom:** The tool can't send one. An admin already turned on **Allow API keys to perform sensitive actions**, so I'd give it our Console Admin API key.

**Priya:** That key fails at both jobs. It doesn't belong to a user or a service account, and three groups of requests stay shut to it even with the setting on. The first is setting a workspace's External Storage or human review. The second is adding, changing or deleting an OpenTelemetry destination, or changing the workspaces it covers. The third is the `data_controls` requests.

**Tom:** So we replace the tool?

**Priya:** We replace the key. A personal key or a service account key can do this work, provided it's scoped to the organization.

**Tom:** And then we can switch the setting off?

**Priya:** No. Those are still API keys, so they need the exception on. It takes both things: the setting and the right key type. That holds for the storage call, for human review if we add it later, and for creating, editing or deleting the telemetry destination itself.

**Tom:** Then a leak of that key would expose these actions too.

**Priya:** Yes. If the tool ever accepts access tokens, we move to one and turn the setting off, assuming nothing else needs it.